The progress updates beta has a complete model list of nine: Claude Fable 5.2, Claude Mythos 5.2, Claude Fable 5.1, Claude Mythos 5.1, Claude Fable 5, Claude Opus 5.6, Claude Opus 5.5, Claude Sonnet 5.6 and Claude Sonnet 5.5. Progress updates are brief notes that Claude writes between tool calls for whoever watches the agent. Every one of the nine is offered through the Messages API on the Claude API, Amazon Bedrock (bedrock-runtime), Microsoft Foundry (hosted on Anthropic), and Claude Models on Google Cloud in both its Anthropic managed and Google managed forms.